Which replies are dead ends? A catering company's order-taking agent sends a follow-up after every response from Claude, whatever came back, and its developer wants a list of exceptions. The agent uses strict tools and message threads, a Messages API beta (header `message-threads-2026-08-12`) where the server stores the conversation and a continue request sends only new messages.

Two values of `stop_reason` call for a new thread in place of a continue request:

| `stop_reason` | What the new thread contains |
| --- | --- |
| `"refusal"` | The conversation with the turn that led to the refusal left out or rephrased |
| `"schema_enforcement_failed"` | The conversation without the failed response |

The second case applies to loops with a schema or strict tools, when output never matches its schema. A thread is append-only, so the edit happens in your own copy, which you send with `system`, `tools` and `"thread": {"type": "create"}`.